**Q: I sent a one-token test to our gateway's `/v1/messages` asking for `claude-sonnet-4-6` and got a 200 with content. So that model is confirmed for Claude Code, right?**

Only part of that is confirmed. When you test an LLM gateway for Claude Code with a minimal request, a `200` with a `content` field means the gateway reached the provider. It doesn't establish which model answered, because a prefix or catch-all rule in the gateway can route the name you sent to a different model.

Open the gateway's logs and see which model handled the request. Run the same test for every model name Claude Code will request, including its background model.